# A day with Claude Tag: one engineer's own channel

Priya is an engineer who keeps a Slack channel for herself and works there with Claude Tag, which is Claude in Slack, summoned by `@Claude`. Her day touches three use cases with different needs for connections, the tools an admin links for a channel.

In the morning she relies on *Work from your own channel*. She asks a scratch question, reads Claude's digest of a channel she doesn't follow, and gets chased about something she said she'd do. None of this requires a connection. GitHub or an issue tracker is optional for it.

Her admin has linked GitHub for the channel, so *Work with GitHub* is available too, and for this use case GitHub is a requirement. Before lunch she asks a question about the repository and gets the answer in the same thread. She has Claude watch a pull request for her. A cleanup chore she has been postponing becomes a draft pull request.

In the afternoon a discussion about a design choice wraps up, and Priya wants a record of it. *Turn threads into docs and tickets* covers that need. From a discussion, Claude can produce a decision doc, a status memo, a ticket, a reply that is ready to send, or a hosted web page. She asks for the decision doc. This use case is for anyone and works with nothing connected, although Drive or an issue tracker may be linked as an option.

Had GitHub never been linked, Priya's morning and afternoon work would still have been possible. Only the repository answers, the pull request watching and the chore-to-draft conversion depended on it.